Dr. Lindqvist coordinates training for a neuroscience department and wants an outline of topics before recommending any AI program to new postdocs.

The Claude Academy course AI Fluency for Scientists (beta) is organized into six sections, in this order:

1. Lay the groundwork: planning how to collaborate with AI and what data to share.
2. Give AI the context and goals it needs: what an AI must know and how to make that persist between sessions.
3. Build good habits for working with AI: seven habits for better results.
4. Learn to work agentically: handing over a whole workflow.
5. Find the edge of Claude's evolving capabilities: seeing how far AI can go today.
6. Set benchmarks for the progress that matters to you: measuring new models on one's own tasks.

She can tell the postdocs that the whole course takes about 3 hours.